AWS account `804820989669` belongs to Anthropic, and its roles are the only ones trusted by the seven IAM roles on an Amazon S3 bucket used for Enterprise Frontier Safeguards (EFS, in beta) customer-owned storage. The calling role's name must start with `anthropic-storage-broker-`, except for the `review` role, which expects `anthropic-review-broker-`. The caller must also be in Anthropic's AWS organization. Two more requirements apply to each role: your external ID, and a source identity from that role's permitted set.